**`claude --settings spellcheck.json` in Claude Code**

The `--settings` flag can turn on Claude Code's spell checking, which underlines misspelled words in the prompt input, for a single session. Save the setting in a JSON file such as `spellcheck.json`:

```json
{
  "spellcheck": { "enabled": true }
}
```

Then launch Claude Code with that file:

```bash
claude --settings spellcheck.json
```

The setting applies to that session only. A checker program (aspell, hunspell, or ispell) must be on your `PATH`.